Three moments typically produce undecodable audio when MP3 is streamed in real-time chunks: the start of streaming, when the first chunk may be too small; brief network delays; and the end of generation, when the final chunk may be partial. At those points FFmpeg occasionally receives incomplete frames, and the listener may hear a brief pop, click or dropout. This explanation comes from the ElevenLabs <> Claude cookbook in Anthropic's claude-cookbooks repository, whose voice assistant script uses MP3 because the ElevenLabs free tier requires it.